A tech lead at a payments startup wants new endpoints to look like the ones her team already maintains. She has tried writing out the house conventions in general terms, such as "keep it clean and consistent," but doubts that such phrases tell an AI coding tool much.

In "How to scale agentic coding across your engineering organization," Anthropic advises showing what success looks like with concrete examples. The article offers two prompt shapes, with brackets marking the material to supply:

```
Follow this existing API pattern [paste code]
```

```
Use this coding style [share guide]
```

For the first she would paste one of the team's existing endpoints, and for the second she would share the team's style guide. Anthropic's reason is that a concrete example provides clearer direction than abstract requirements when working with an agentic coding tool such as Claude Code.